**Before, during and after a Claude stream: three jobs in Java**

Rebuilding a full reply from a Claude API stream splits into one job per phase. Ahead of the request, you need an object that collects events. While chunks arrive, each `RawMessageStreamEvent` must be given to that object. Once nothing more is coming, you ask it for the assembled message. The Anthropic Java SDK names these steps `MessageAccumulator.create()` (static), `accumulate(event)` and `message()`. Should the target type be `BetaMessage` and not `Message`, switch to `BetaMessageAccumulator`, whose usage is the same.

```java
MessageAccumulator messageAccumulator = MessageAccumulator.create(); // before
messageAccumulator.accumulate(event);                                // for each event
Message message = messageAccumulator.message();                      // after
```